A fitness coaching app's verifier worked on day one, and its developer is now writing the second run. Her draft repeats the first request for the log's current signed state, with nothing tying it to yesterday's result.

For the Access Transparency transparency log, in beta on the Compliance API, that signed state is called a checkpoint, and the way to get it depends on the run:

- **First run:** fetch it from the checkpoint endpoint.
- **Every later run:** request a consistency proof from the tree size you saved. A consistency proof shows that the current log extends the earlier one unchanged.

The consistency proof response contains the latest checkpoint together with the proof, so one request supplies both. Her verifier should branch on whether a saved checkpoint exists, and check the returned checkpoint's origin line and signatures before relying on it.